**"Bound to a different conversation"? It's the same chat! What is this 400, and which of my dozens of messages caused it?**

The Claude API uses that wording when a thinking block fails the prefix check. Models with preserved thinking, such as Claude Fable 5.1, compare each thinking block you send back with the conversation that produced it, so the same chat can fail once earlier messages, `system` or `tools` have changed. With `prefix_mismatch_behavior` set to `"error"` (beta header `thinking-binding-controls-2026-08-01`), that failure becomes a 400.

Read the very start of the error message: it gives the path of the first block that failed, which shows where in your request the trouble begins. After a compaction (beta), look for an edited kept message, a skipped or added message before the first kept one, or changed `system` or `tools`.